Reading the status code, the headers or the raw body of a Claude API response from Java requires the HTTP-level response object. The Anthropic Java SDK represents it as `HttpResponseFor` and its headers as `Headers`, both in the `com.anthropic.core.http` package. Given an `AnthropicClient` named `client` and a `MessageCreateParams` named `params`:

```java
HttpResponseFor<Message> message = client.messages().withRawResponse().create(params);
Headers headers = message.headers();
int statusCode = message.statusCode();
```

The prefix that produces this object, and that works before any HTTP method call, is `withRawResponse()`.